A front-end engineer at a fitness startup is prototyping live workout classes with the Zoom Video SDK and plans to add Zoom's UI Toolkit. She asks a teammate whether the toolkit uses differently named credentials, and which app page holds them.

One row in the environment variables hub of the Zoom plugin (anthropics/knowledge-work-plugins repository) covers both products. The hub, a normalization map of common `.env` keys, lists these for the Video SDK and the UI Toolkit together:

```
ZOOM_VIDEO_SDK_KEY=
ZOOM_VIDEO_SDK_SECRET=
```

Their values are found in Zoom Marketplace under the Video SDK app credentials. The `VIDEO` part of the names matters, because the hub lists `ZOOM_SDK_KEY` and `ZOOM_SDK_SECRET` on a different row for the Meeting SDK or SDK-based products. For product-specific details, the engineer can read `references/environment-variables.md` in the plugin's `video-sdk` and `ui-toolkit` skills.